On a bus-stop information screen, answers have to fit in two lines, so the Go service behind it inserts a beta system message asking Claude for brevity. It creates the instruction with the everyday text-block helper, and the compiler rejects that argument under v2 of the SDK.

In the Claude Go SDK v2, which uses API version `2026-10-21`, `BetaSystemMessageParam.Content` is a `[]BetaSystemMessageParamContentUnion`. That union holds three kinds of block: `text`, `tool_addition`, and `tool_removal`. `NewBetaSystemMessage` takes blocks of this type, so the argument passed to it is rewritten with the text in the `OfText` field:

```go
// Before
anthropic.NewBetaTextBlock("Be brief.")

// After
anthropic.BetaSystemMessageParamContentUnion{OfText: &anthropic.BetaTextBlockParam{Text: "Be brief."}}
```

The service's `NewBetaUserMessage` calls work as before. A non-beta system message uses yet another type: `SystemMessageParam.Content` is a `[]TextBlockParam`.